A fishing-charter company has a Python backend and a TypeScript booking widget, and both expose a conditions lookup to Claude. Each lookup builds an object with temperature and sky condition, and the developer's first draft hands that object straight back.

Tools used with the beta tool runner in Anthropic's SDKs, which executes them when Claude calls, should encode structured data as a string before returning it. In Python:

```python
return json.dumps({"temperature": "20°C", "condition": "Sunny"})
```

In TypeScript:

```typescript
return JSON.stringify({ temperature: "20°C", condition: "Sunny" });
```

The returned string becomes one text content block. Numbers fall under the same rule, so a tool that adds up passengers on two boats ends with `return str(a + b)` in Python or `return String(input.a + input.b)` in TypeScript.